On the last business day of every month, a controller at an insurance company works down the same list of tasks, drafts the entries that need posting, and writes up the results for finance leadership. She would like an agent to take the first pass.

Month-end closer is the Anthropic template for this cycle. It runs the close checklist, prepares journal entries, and produces close reports, which are the three parts of her routine.

Month-end closer is in the finance and operations group of Anthropic's ten pre-built finance agent reference architectures. These are templates that package the skills, tools, and data connections a workflow needs, and her company can customize this one to its data sources and review steps. It can run as a plugin in Claude Cowork and the Microsoft 365 add-ins, or via Claude Managed Agents. Either way, her analysts review, iterate on, and approve the entries and reports.